**A long SQL query appearing all at once**

Analysts using a data-notebook product ask Claude for a report, and Claude passes a long query to a tool. The cell stays blank and then fills in one jump. The product team would like the query to show up progressively.

Fine-grained Tool Streaming in the Claude API does this: it streams tool inputs as they are written. The notebook can display the query while it grows.

The cost is extra care in parsing. An app that uses Fine-grained Tool Streaming must handle JSON that is invalid or only partial, so the notebook should not assume that what it has received will parse, and it should check the input before running the query. The team should also confirm the feature's availability for their setup. Availability and the handling of invalid or partial JSON are both covered in its documentation on platform.claude.com.